The cost dashboard for a pub-quiz question generator shows two flat lines. The developer set `cache_control={"type": "ephemeral"}` in the Python SDK call to `claude-opus-5-6`, appended an operator note after the second user turn, and now suspects that the note broke caching.

The likelier cause is size. Prompt caching in the Claude Messages API requires the conversation to meet a minimum cacheable prompt length. Below it, `cache_creation_input_tokens` and `cache_read_input_tokens` both stay at 0 even though `cache_control` is present, and they remain there until the conversation has grown long enough.

The note itself, a mid-conversation system message (`role: "system"` within `messages`), leaves already-cached turns unchanged, so it is no obstacle to a cache read. A meaningful check uses a longer quiz session: one request caches the conversation so far, and the next one, carrying the note, reads the unchanged prefix from cache.